A managing director types a company name into Claude and expects research to begin at once. With the fsi-strip-profile skill from the investment-banking plugin in Anthropic's anthropics/financial-services repository, two questions come first. The skill, which builds strip profiles (company profiles for pitch books and deal materials), follows a three-step workflow: clarify requirements, research and plan, then create the slides one by one. In step one it tells Claude to ask whether the profile should be single-slide or multi-slide, where multi-slide means 3-4 slides, and whether there are specific focus areas or topics to emphasize. Research starts only after the user confirms. So the director might answer "single slide, emphasize the recent acquisitions," and only then does the skill have Claude move on to the research and planning step.